**Q: When Anthropic says the Messages API is eligible for zero data retention and HIPAA, which endpoint does that refer to exactly? I like to track these things by path, not by product name.**

The path is `/v1/messages`. It is the one endpoint named as applicable for the data handling statuses of the Claude Messages API, and both statuses attach to it:

- **Zero data retention (ZDR):** eligible, with restrictions applying to Covered Models. This covers standard API calls for generating Claude responses.
- **HIPAA readiness:** eligible.

Because only `/v1/messages` is named, these two statuses tell you nothing either way about other endpoints. For any other Claude Platform feature that you call, look up that feature's own data handling status separately.